Only office addresses may reach the login system at a car rental company. An engineer who is about to register the fleet-status server in claude.ai suspects that sign-in needs extra work.

It can. With an MCP tunnel in Claude Enterprise, the standard steps add a custom connector with **Tunnel OAuth configuration** left off. When the OAuth authorization server is inside your network, or its source-IP allowlist blocks Anthropic, two cases replace those steps:

* **No route on the tunnel:** The authorization server has no entry under `routes` in the proxy config. Set up OAuth sign-in through the tunnel instead.
* **A route and no split metadata:** The route exists, but split metadata has not been published. Set the Tunnel OAuth configuration instead.

With both a route and split metadata, the standard steps apply once `authorization_servers` in the MCP server's `/.well-known/oauth-protected-resource` lists that route's hostname.